# Search your codebase before pointing it at `claude-sonnet-5-6`

A text search finds several Messages API patterns that break on Claude Sonnet 5.6. Look for the following.

**`temperature`, `top_p`, `top_k`.** Claude Sonnet 5.6 returns a 400 error when any of these sampling parameters is in the request body, even at its default value. API versions before `2026-10-21` are more lenient: they fail only on a non-default value, or on `temperature` and `top_p` together. In code from Claude Sonnet 4.6, Sonnet 4.5, Sonnet 4 or Haiku 4.5, delete them and guide the model through the prompt.

**`tool_choice`** (java, php: `toolChoice`; csharp, go: `ToolChoice`). Types `any` and `tool` force a tool call, and Claude Sonnet 5.6 rejects both with a 400 error. Include token counting calls in the search, because that endpoint rejects them too. Code from Claude Sonnet 5, Sonnet 4.6, Sonnet 4.5, Sonnet 4, Haiku 5.5 or Haiku 4.5 should send `{"type": "auto"}`, say in the prompt when to use the tool, and cope with an answer that makes no call.

**An assistant message in last position.** This is a prefill, text that starts the model's reply. Code from Claude Sonnet 4.5, Sonnet 4 or Haiku 4.5 may have one, and Claude Sonnet 5.6 answers it with this 400 error:

```text
This model does not support assistant message prefill. The conversation must end with a user message.
```

**Parsers that take the first block or rely on field position.** With structured outputs (JSON that follows your schema) on Claude Sonnet 5.6, an early `text` block can contain unfinished JSON, so parse the last one. Fields may arrive out of schema order, so look them up by key.

**`client.messages.parse()`** in Python and TypeScript. It can raise a JSON error, so confirm that every call site catches one.